An allowance of 300 requests per minute is shared among every `GET` request and every validation request in the Claude API's beta Plugins API. The count is kept against the organization in which the key was created. A key lacking an organization of its own counts against the parent organization instead. Get Plugin Marketplace, which retrieves a marketplace by ID, draws on this shared rate limit. Like the rest of the Plugins API, it is open to Claude Enterprise organizations only, and not where HIPAA readiness is enabled.